**A colleague wants us to run two Claude models together. Surely adding a second model just raises the bill?**

The aim is the opposite. On Claude Platform, combining models is a way to reduce cost: a multimodel strategy pairs a lower-cost model with a frontier model so that most tokens are billed at the lower rate. The useful comparison is with an application that runs everything on the frontier model and therefore pays that model's rate for every token.

The saving depends on where the tokens go, so the lower-cost model needs to handle most of them. The two usual arrangements are an executor that escalates hard decisions to an advisor, and an orchestrator that delegates bulk work to lower-cost workers. For measured examples, see Anthropic's guide "Optimizing for cost and intelligence."